The lower part of the income statement in the 3-statement-model skill's formula reference (anthropics/financial-services) follows the EBIT and EBITDA lines. Interest Expense is subtracted to give EBT, or pre-tax income. Net operating loss (NOL) utilization, taken from the NOL schedule, then reduces that amount to Taxable Income, and Taxes are computed on Taxable Income before the layout ends at Net Income.

```
(-) Interest Expense
────────────────
EBT (Pre-Tax Income)
(-) NOL Utilization (from NOL schedule, reduces taxable income)
────────────────
Taxable Income
(-) Taxes (Taxable Income × Tax Rate)
────────────────
Net Income
  Net Income Margin %
```